**The Terraform option in the Connect storage dialog**

**Terraform** is the option you select in the Claude Console's **Connect storage** dialog to get the setup file for a Google Cloud bucket in Enterprise Frontier Safeguards (beta). After selecting it, enter your project's ID and download `customer-bucket-setup-gcs.tf` to an empty folder. Run the setup commands in that same folder. The dialog displays the two `terraform` commands with your own values already in them.